**Q: What is Tabnine, and what does Claude do inside it?**

Tabnine is an AI coding assistant. According to Anthropic's Claude Platform case study on the company, Tabnine uses Claude for three kinds of help: explanations, suggestions and code generation. The case study puts the audience at over 1 million developers every month and says that Tabnine serves them while maintaining high customer privacy standards. Privacy is one of three priorities attributed to Tabnine, alongside security and personalization. The Claude model named in the account of Tabnine's evaluation is Claude 3.5 Sonnet.